**When `design_systems_migration_stop_requested` is recorded, and what it points to**

In the Claude Compliance API feed (`GET /v1/compliance/activities`), `design_systems_migration_stop_requested` marks a member's request to stop a migration of Claude Design projects to claude.ai artifacts. The activity is written only if the request was accepted, and no migration has more than one. Its `design_systems_migration_id` string, for example "dsmg_01HX...", identifies the migration by the same value that appears in that migration's `design_systems_migration_started` activity.